Cost report data for an organization comes as time buckets from GET /v1/organizations/analytics/cost_report. The Anthropic Go SDK, anthropic-sdk-go, types each bucket as `anthropic.BetaAnalyticsCostReportTimeBucket` and places the buckets in a `*pagination.ReportPageCursor`. Among the beta organization analytics methods, the one that requests this cost report is `client.Beta.Organization.Analytics.CostReport.List`.

```go
// client is the SDK client and ctx is a context.Context.
// query is an anthropic.BetaOrganizationAnalyticsCostReportListParams value.
report, err := client.Beta.Organization.Analytics.CostReport.List(ctx, query)
// report is *pagination.ReportPageCursor[anthropic.BetaAnalyticsCostReportTimeBucket]
```